**TypeScript worker, internal MCP server. Which functions do I call?** *A sister team will do the same in Go, and a third is asking about PHP.*

In a self-hosted Claude Managed Agents (beta) worker written in TypeScript, convert the server's tools with `mcpTools()` and register the result next to the built-in toolset, `betaAgentToolset20260401()`. The Go team converts with `mcp.NewBetaTools()` and registers alongside `agenttoolset.BetaAgentToolset20260401()`.

The PHP team can't follow this recipe in PHP. Serving the tools this way depends on `EnvironmentWorker`, the SDK's prebuilt worker, and only the Python, TypeScript and Go SDKs include it. In either supported language, connect to the MCP server at startup and hold one session open while the worker runs.